If an organization has values for requests, input tokens and output tokens per minute on a model group, and a Claude workspace overrides only the first, the full listing shows three limits for that group. The request limit carries the workspace's stored number, and the two token limits carry the organization's. A type overridden by the workspace is listed even when the organization has no value for it, and no type is repeated. The Rate Limits API (Admin API) builds `limits[]` this way when the workspace list call includes `include_inherited=true`.